For a trade-secret or trademark question in the ip-legal plugin of Anthropic's claude-for-legal repository, the command to use is `/ip-legal:infringement-triage`, with the mode that fits the issue. Those two areas fall outside freedom-to-operate triage, which is a first look at potentially blocking patents. The redirection is written into `/ip-legal:fto-triage`, which names trade-secret and trademark analysis among the things it does not handle.